Developers who set `budget_tokens` by hand on earlier Claude models were using extended thinking, the manual mode. Claude Mythos 5.2 works differently: the model itself chooses the amount of thinking, and the developer influences it through the effort parameter. A Claude API request that leaves effort unset gets `high` on Claude Mythos 5.2. The name for this model-decided behavior is adaptive thinking, which Claude Mythos 5.2 keeps always on.